# How to prepare an MCP server for submission to an Anthropic Directory

Submitting an MCP server to an Anthropic directory, repository, surface, or similar offering (a "Directory") commits you to the Anthropic Software Directory Terms. These steps cover several of those commitments.

1. **Confirm your rights.** You warrant that you have, and will maintain, all rights necessary to provide the server to users and to grant Anthropic the rights set out in the terms.
2. **Read your descriptions and documentation as public material.** Anthropic receives non-exclusive, royalty-free, worldwide licenses to reproduce, display, and distribute them in connection with presenting the server in the Directories. This includes what you provide and what is made available through the server itself.
3. **Verify what you tell Anthropic.** Any information you give must be accurate and up-to-date.
4. **Determine whether the privacy condition applies.** If you or the server collects or shares user information or other personal data, provide a privacy policy for the server and adhere to it. Supply all applicable third-party privacy policies as well. Each policy has to describe clearly and accurately what user information you and third parties collect and how it is used and shared.
5. **Set up vulnerability reporting.** You must implement and maintain a mechanism for receiving security vulnerability reports from Anthropic and from third parties, and you must investigate those reports with a reasonable standard of care.
6. **Check your public wording.** Statements about the Anthropic Services that suggest partnership with, sponsorship by, or endorsement by Anthropic require Anthropic's prior written approval. Anthropic's Trademark Guidelines apply to you at all times.